# Bug report: inventory agent drops a lookup on long turns

**Component.** An agent on the Claude API that calls `claude-sonnet-5-6` with Resumable Messages turned on. The feature is in beta and uses the header `resumption-2026-10-08`. It allows a turn to pause before Claude finishes and to be continued with a token. The agent's tools are client tools, meaning our own code executes them.

**Observed.** On a turn that spanned four responses, the last one arrived with `stop_reason` set to `tool_use`, and the agent executed nothing. On another turn, the argument parser threw an error on a call that had been cut off.

**Cause 1.** The loop searched only the final response for `tool_use` blocks. With Resumable Messages enabled, that response may contain none, because the calls can sit in earlier responses of the same turn.

**Cause 2.** The loop handed a partial call to the parser. A pause can land in the middle of a tool call, and such a call is not to be parsed or run.

**Why the old loop was wrong.** It was written from the general tool use steps. For a request that enables Resumable Messages, the resumption rules take the place of those steps for the same stop.

**Fix.**

1. At each pause, return the finished `tool_use` blocks alongside the other complete blocks, and attach no `tool_result`.
2. Wait for `stop_reason` to be `tool_use`. Then gather calls from all responses of the turn, leave out skipped calls, and execute the rest.
3. Reply in a fresh `user` message with exactly one `tool_result` for each executed call. That request still has `resumption` enabled and carries no token.